**`thinking` values accepted and rejected by the always-thinking Claude models**

`thinking` cannot switch reasoning off on Claude Opus 5.5, Claude Opus 5.6 or Claude Sonnet 5.6, because thinking is always on for these three models. The Messages API treats the possible settings as follows:

- Field omitted: accepted, and equivalent to adaptive.
- `{"type": "adaptive"}`: accepted.
- `{"type": "disabled"}`: 400 error, whichever `output_config.effort` level accompanies it.
- A thinking budget (`budget_tokens`): 400 error.

A request body for `claude-opus-5-6` can therefore leave `thinking` out entirely.